**Questions from Claude Code marketplace maintainers**

*Can I define a Claude Code plugin marketplace without hosting a `marketplace.json` file?*
Yes. A marketplace source of type `settings`, written in the `extraKnownMarketplaces` setting, carries its catalog inline in `plugins`.

*What may I call an inline marketplace?*
Its `name` must match the `extraKnownMarketplaces` key it is listed under, and reserved marketplace names are not allowed.

*Which fields does an inline plugin item take?*
There are eight: `name`, `source`, `description`, `version`, `strict`, `engines`, `headers`, and `headersHelper`.

*Why can't an inline item point to a relative path?*
No repository exists for the path to resolve against, so each item's `source` must be written as an object type.

*If I keep a marketplace file instead, how do I check it?*
Run `claude plugin validate <path>` and pass either the marketplace root, which is the directory containing `.claude-plugin/`, or the marketplace file. Name the file `marketplace.json`, which is what makes the command validate it as a marketplace and not as a plugin manifest.

*How do I tell which plugin a validation message is about?*
Entries are named by index, in the form `plugins.1.source` or `plugins[1].source`. When the index is followed by `plugin.json →`, as in `plugins[2] plugin.json →`, the message concerns the files of that plugin.

*Why does a warning mention Claude Desktop?*
It points out a name that Claude Desktop rejects.